**Q: I run an MCP server with lots of long-running tasks, and I assumed I had to keep every one around until the client collected it. Is there any point where I'm allowed to clean up?**

Yes, once the task's time to live has passed. SEP-2663, the MCP Tasks Extension proposal created 2026-04-27, gives a task a `ttlMs` field, its TTL in milliseconds. After the TTL elapses, a server MAY mark the task as `failed` at any point, and it MAY subsequently delete the task at any time.

Both steps are permissions, so a server need not act at the moment of expiry. For client authors, this means that a task past its TTL might show up as `failed` or might be gone. The value of `ttlMs` MAY also change while the task exists. SEP-2663 is kept as a historical record, and the current MCP specification is authoritative.